**Reference card: take-over calls in the Claude SDK tool runners, sorted by effect**

The tool runner (beta) is the SDK helper that runs the agentic loop on the Claude Messages API: it calls the API, executes your tool functions and returns their results. Each iteration yields the assistant message before the tools run. A *take-over* uses that moment: your code inspects the tool call and sends the assistant message and the `tool_result` blocks itself. The seven SDKs fall into four groups.

*The function is stopped.*
- Java: `runner.setNextParams(...)`.
- Ruby: `runner.feed_messages(...)`, called inside `each_message`. Count these turns yourself, since `max_iterations` skips them.

*The function is stopped on one condition.*
- TypeScript: `runner.pushMessages(...)`.
- PHP: `$runner->pushMessages(...)`.

Both need two messages, the assistant turn and a user turn with a `tool_result` for every call. With the assistant turn alone, the tools execute anyway. The complete TypeScript form is:

```typescript
runner.pushMessages(
  { role: "assistant", content: message.content },
  { role: "user", content: toolResults }
);
```

*The method exists, but the function still runs.*
- Python: `runner.append_messages(message, tool_results)`.
- C#: `runner.PushMessages(...)`. Put the check in `Run` and return a "user declined" result from there.

*No take-over exists.*
- Go: `AppendMessages` does not take over the turn, so the check goes in the tool's handler.

Similar names hide different behavior. C#'s `PushMessages` differs from TypeScript's `pushMessages` by one capital letter, yet only the TypeScript call can prevent execution. A gate written inside the tool's own function works in every one of these SDKs, and any loop that denies calls by take-over should have a limit on its number of turns.